A school secretary's inbox mixes long routine messages with a few time-sensitive ones. Her son, setting up an alert for her, wonders how much text to send to the model and what to ask for in return.

The listener-creator skill in Anthropic's Email Agent Demo has an urgency-detection example. It passes the subject and the first 500 characters of the body to `context.callAgent()`, the listener method for AI analysis:

```typescript
const analysis = await context.callAgent<{ isUrgent: boolean; reason: string }>({
  prompt: `Analyze if this email is urgent:
Subject: ${email.subject}
Body: ${email.body.substring(0, 500)}

Is this email urgent or time-sensitive? Consider context, not just keywords.`,
  schema: {
    type: "object",
    properties: { isUrgent: { type: "boolean" }, reason: { type: "string" } },
    required: ["isUrgent", "reason"]
  },
  model: "haiku"
});
```

The result must contain a boolean `isUrgent` and a string `reason`. The example uses `"haiku"`, which the skill calls fast and cost-effective.